**Is there a constructor for assistant turns on the beta side of the Anthropic Go SDK, or do I rebuild Claude's response by hand?**

Neither is the way to do it. A `NewBetaAssistantMessage` constructor does not exist in the Go SDK, and no manual rebuilding is needed, because the beta response converts itself. Call `ToParam()` on it and append the result to the `Messages` slice of your `anthropic.BetaMessageNewParams`:

```go
resp, err := client.Beta.Messages.New(ctx, params)
if err != nil {
    log.Fatal(err)
}

params.Messages = append(params.Messages, resp.ToParam())
```

After that line, `params.Messages` (a `[]anthropic.BetaMessageParam`) includes Claude's turn, and the history is ready to be extended for the next Claude API call. This round-trip is the one to use with the beta compaction and context-editing features, which are configured through `ContextManagement` on the same params struct.